**Proxy or no proxy: editing the Claude Code HIPAA settings example**

An organization without a proxy removes six lines from the settings file of the Claude Code HIPAA settings example: four proxy variables and two `NO_PROXY` lines. An organization that has a proxy keeps the four variables and writes its own address into them. Skipping the edit prevents Claude Code from starting, because the shipped value is only a placeholder:

```
proxy.example.internal:8080
```